**Scoping memo: what we build and what Anthropic runs for the tutoring agent**

To: product lead. Subject: engineering work implied by each Anthropic-provided tool on the Claude API.

You asked why three built-in tools produce three different estimates. The estimate depends on which side executes the tool.

| Requirement | Tool | Side | Our work |
| --- | --- | --- | --- |
| Run Python to check a student's answer | Code execution | Server | No sandbox to manage |
| Recall a student's progress next week | Memory | Client | Storage backend |
| Demonstrate steps in a graphing app | Computer use | Client or server | Depends on hosting choice |

**Code execution** is the smallest item. It gives Claude an Anthropic-hosted container that already includes file and bash sub-tools, and none of that code executes on our side.

**Memory** needs real engineering time. It is the right tool for saving context across sessions, and Claude uses it by reading and writing a `/memories` directory. What stands behind that directory is up to us, because the storage backend is the developer's to implement.

"Client-side" does not mean that we invent the tool. For client-side tools Anthropic has already set the name, the schema and Claude's usage pattern, and it offers reference implementations. What remains ours is the harness, meaning our code that executes each call Claude makes.

**Computer use** cannot be estimated until we choose. If we self-host, we run the environment and the tool is client-side. If we take the Anthropic-hosted option, it is server-side. Please tell us which you prefer before the next planning round.